A `hooks` entry or a scoped permission rule such as `Bash(npm *)` in a Claude apps gateway policy is never included in the configuration Claude Desktop fetches at `/user/bootstrap`, because Claude Desktop has no equivalent for those keys. Other Claude Code settings do carry over. Reading the matched policy's `cli` or `code` block together with top-level gateway config, the gateway works out Claude Desktop's models, disabled tools, egress allowlist, and OTLP endpoint, and serves them in what is called the bootstrap response.